An event page protected by a shared code is something Claude can handle in the built-in browser of Claude Desktop, either by requesting the code from the user or by proposing one it located. A located code remains in the chat afterward. This passcode handling depends on running the latest Claude Desktop version, and some organizations don't have it. If Claude never offers a found passcode on a Team or Enterprise plan, the setting to check is **One-time sign-in codes**, which has to be turned on.